`user.define_outcome` remains the starting event for a Claude Managed Agents (beta) scheduled run that produces a report, a dataset or a PR, even when the agent goes on to email or post the result. The artifact exists and the grader can score it, whatever happens to it afterward. The exception covers a different kind of cron-fired run, one whose work is changing records in outside systems (filing, escalating or closing tickets), which begins with `user.message`.